To keep a civil element chart tied to the counts as pleaded instead of a generic version, the complaint, counterclaim or answer is loaded at the outset. The same opening step fixes which cause of action or defense is at issue, which side the chart serves, and which state and court apply, with a separate chart for each count when there are several. These are Claude's instructions in Step 1 of civil mode in `/claim-chart`, a litigation-legal skill in Anthropic's claude-for-legal repository.